**Q: I already have a Website Auditor key. Am I right that the plugin has a tool that tells me where I stand, whichever valid key I hold?**

Yes. The tool is `check_upgrade_status`, one of the 14 tools in the Website Auditor plugin on the Claude marketplace. The listing states that it "reports your standing with any valid key." The condition is that the key must be valid. For context, auditing your own site with Website Auditor needs a subscription at $10/month, with a 7-day free trial for eligible new customers (payment method required, no charge until the trial ends). The tool that the listing offers for trying the plugin with no API key is a different one, `get_sample_audit`.